The `/logout` command in Claude Code is unavailable when Claude Code is set up to use Microsoft Foundry. The reason is that authentication in this configuration is handled through Azure credentials: an API key in `ANTHROPIC_FOUNDRY_API_KEY`, Microsoft Entra ID through the Azure SDK default credential chain, or a bearer token in `ANTHROPIC_FOUNDRY_AUTH_TOKEN`.